**`tool_choice`, `toolChoice` and `ToolChoice`**

`tool_choice`, `toolChoice` and `ToolChoice` are spellings of one Claude Messages API parameter, the one that controls whether Claude calls a tool. Java and PHP use `toolChoice`, while C# and Go use `ToolChoice`. The value is an object with a `type` of `auto`, `any`, `tool` or `none`. With the `tool` type, the object also carries the tool's `name`, as in this Python argument:

```python
tool_choice={"type": "tool", "name": "get_weather"}
```

The `tool` and `any` types return a 400 error on Claude Fable 5.2 and 5.1, Mythos 5.2 and 5.1, Opus 5.6 and 5.5, and Sonnet 5.6 and 5.5.